Searching across a collection of documents can mean several things: finding which files are relevant, using grep to match a pattern, reading one file from start to finish, or running hybrid retrieval. All four are offered as filesystem-style tools over indexed documents by one service with a plugin in the Claude marketplace. That service is LlamaParse, which handles the indexing as well as the search.